A request made in a channel thread does not always call for a text answer. It may need a chart or file with its sources noted, an interactive page, or an output that is kept up to date. It may also need an action in a connected tool, for example filing a ticket, updating a record or opening a pull request, with the outcome reported in the thread. At other times an ordinary message is enough. Claude Tag covers all of these, and Claude uses the form that suits the task.